**Q: One file in my C# app calls both the regular and the beta Claude messages endpoints. Can I build a single `MessageCreateParams` and use it for either?**

No. The Anthropic C# SDK defines two classes with that name, one in `Anthropic.Models.Messages` and one in `Anthropic.Models.Beta.Messages`, and the one you use has to match the client path you call. The non-beta class goes with `client.Messages.*`, and the beta class goes with `client.Beta.Messages.*`. In a file that needs both, C# aliases (the alias names here are arbitrary) keep them apart:

```csharp
using NonBetaParams = Anthropic.Models.Messages.MessageCreateParams;
using BetaParams = Anthropic.Models.Beta.Messages.MessageCreateParams;
```